**Q: Zyte Web Data is in my Claude Code setup. What do I type to start a scrape?**

Run the `/scrape` command, followed by a URL and a description of what you want to extract. The plugin's marketplace listing gives this example:

```
/scrape https://books.toscrape.com extract book titles, prices, and ratings
```

Here `https://books.toscrape.com` is the target website, and "extract book titles, prices, and ratings" is the plain-English description of the data to collect. From that one line, Zyte Web Data walks you through a five-stage workflow that begins with defining the extraction schema and ends with assembling a Scrapy spider, the program that crawls the site.